**What are the IDs in `stop_reason.event_ids`?** I got an idle event from a Claude Managed Agents session and assumed every ID in it needed an allow or a deny.

They identify the calls that are still waiting on you, and approval isn't the only thing a call can wait for. In Claude Managed Agents (beta), when a call is still pending and the session has no other work, it emits `session.status_idle` with `stop_reason.type` set to `requires_action`. The `stop_reason.event_ids` array also covers custom tool calls (tools your application runs) that need a custom tool result.

Look up each ID's tool-use event first. Send a `user.tool_confirmation` only where `evaluated_permission` is `"ask"`, because the API returns a 400 error otherwise. In sessions with async tools, this idle event might never arrive.